**Q: I got the scheduled repository reviewer from the Claude Cookbook running. Right now it just reviews in general. How do I make it watch for something specific, like people adding packages?**

Edit the follow-up prompt. The recipe (Claude Agent SDK for Python, published August 26, 2026) gives the repository one full baseline review on the first run, and every later run resumes that session and receives the follow-up prompt. Point that prompt at whatever the review should track from cycle to cycle. New dependencies is one of the suggested targets, alongside breaking API changes and TODO debt. For your case, have the follow-up prompt ask about dependencies that appeared since the previous review.